Someone who keeps work in Jira, Confluence, Bitbucket or Loom and wants Claude to search it, read it or update it can add the Atlassian connector. Other Atlassian apps are covered as well, and all three kinds of work are carried out with the permissions the person already has in Atlassian. The connector's page in the Claude marketplace is claude.com/marketplace/plugins/atlassian-connector.